Why would a short follow-up such as "thanks, try again" be refused right after an earlier message was blocked? The follow-up doesn't travel alone: the full conversation, blocked message included, is part of the new request, and a security server that judges the entire transcript reaches the same deny. This is how Inference hooks work in Claude Enterprise organizations. The way forward is to take the offending content, and any file Claude would reread, out of what the app sends next.